The itinerary builder on a travel site feels sluggish, and its developer has been flipping settings at random in the hope that one helps. The builder makes several Claude API calls per trip.

Latency work on a Claude API application begins with a profile, and `/claude-api latency-optimize` typed with nothing after it produces one before asking any questions. It reads the code that calls the API along with any timing logs, then works out what travelers wait for and where the time goes. It returns those findings with the two or three changes that fit this code, stating for each what it risks and what measuring it would take.

The order matters because a task's time has several parts: the number of calls, time to first token (how long until a response starts), output tokens, output speed, and time outside the model. The profile shows which part deserves attention.